**Review thread: first Claude API call in our Rust service**

Submitted `src/main.rs`, using the Anthropic Rust SDK with `claude-opus-5-6`:

```rust
use anthropic::{
    Client,
    types::messages::{MessageCreateParams, MessageParam, Model},
};

#[tokio::main]
async fn main() -> anthropic::Result<()> {
    let client = Client::from_env()?;

    let question = MessageParam::user("Explain a binary search in two sentences.");
    let params = MessageCreateParams::builder()
        .model(Model::ClaudeOpus5_6)
        .max_tokens(1000)
        .messages([question])
        .build();
    let message = client.messages().create(params).await?;

    println!("{}", message.text());
    Ok(())
}
```

**Reviewer:** The setup instructions in your description list only `cargo add anthropic`. This file uses `#[tokio::main]`, so add `cargo add tokio --features macros,rt-multi-thread` before `cargo run`.

**Author:** Fixed. Is the signature of `main` right?

**Reviewer:** Yes. It is async and returns `anthropic::Result<()>`, which pairs with the `?` after `Client::from_env()` and after `.await`. The imports are correct too: `Client` from the crate root, and `MessageCreateParams`, `MessageParam` and `Model` from `anthropic::types::messages`.

**Author:** I first typed `CLAUDE_OPUS_5_6` for the model.

**Reviewer:** That spelling belongs to other SDKs: `Model.CLAUDE_OPUS_5_6` in Java, `Model::CLAUDE_OPUS_5_6` in PHP, `Anthropic::Model::CLAUDE_OPUS_5_6` in Ruby. Rust's is `Model::ClaudeOpus5_6`, as you have it now.

**Author:** Should I loop over the content blocks, the pieces that make up a reply, to print the answer?

**Reviewer:** Not for this. `message.text()` gives the response text, and `println!` prints it directly. The request side reads well: `MessageParam::user` makes the user turn, the builder takes the model, `max_tokens` and the `messages` array, and `client.messages().create(params)` sends it. Approved.